Two campus IT developers compare notes: both universities use Claude in a vendor's research-writing tool, and both were asked to apply from the vendor's link for zero data retention or Enterprise Frontier Safeguards (in beta). One school is private and the other public, so one checklist won't serve both in the Verification Portal, Anthropic's site for applying to programs. The private university adds an accreditation ID and can skip only the registration number, which leaves the finance figure and majority owner on its list. The public university adds an accreditation ID and a government web page that names it. It can skip three items: the finance figure, the majority owner, and the registration number. Each developer should collect the accreditation ID before opening the form.